**Capturing Claude's answer in a shell variable reliably**

*I assumed the reply is always block zero of the response from `ant messages create`, so I index by position. A coworker says that's fragile.*

Your coworker is right. The first content block can be a thinking block, so position doesn't identify the reply. Select by block type, as in this Anthropic CLI request to `claude-opus-5-6`:

```sh
ANSWER=$(ant messages create --model claude-opus-5-6 --max-tokens 1024 \
  --message '{role: user, content: [{type: text, text: "Name three prime numbers."}]}' \
  --transform 'content.#(type=="text").text' -r)
```

`--transform` takes a GJSON path, and `#(type=="text")` picks the block whose `type` is `text`. The `-r` flag (`--raw-output`) prints the string without quotes.